Two sister companies compare notes on their product-description writers. The shoe retailer calls the Claude API directly, while the luggage brand uses Claude Models on Google Cloud (Anthropic managed). Both see **Custom tier** in the Claude Console, so both assume they can spend without a monthly ceiling.

Only the shoe retailer is right. An organization that is on the Custom usage tier has no monthly spend cap, and its limits are arranged with its account team. On Claude Models on Google Cloud (Anthropic managed) and on Claude Platform on AWS, however, the Console shows **Custom tier** for every organization, whatever its usage tier. The caps still apply there: $500 USD for Start, $1,000 USD for Build and $200,000 USD for Scale. The luggage brand should budget against its cap, bearing in mind that how spend is counted and how to raise the cap can work differently on those two platforms.